Retrying three times is how a language-course builder handles any rejected message to its lesson-writing agent. Sometimes all three retries fail with the same 400.

Resending doesn't help, because Claude Managed Agents (beta) rejects a `user.message` in two idle states, and each needs its own action from the client:

| Session is `idle` with | Meaning | What clears it |
|---|---|---|
| `requires_action` | Tool calls are waiting on the client | Answer the waiting calls |
| `budget_reached` | The session hit its budget | Raise or remove the budget |

There is one exception to the first row: with async tools, the message is usually accepted even during `requires_action`.

The developer should replace the retry loop with a check of which state the session is in, clear that state, and then send the author's message.